Every Monday, a platform engineer opens Claude Code and types the same prompt asking for a summary of stale branches. A second chore, generating release notes, has to happen inside the company's existing build pipeline.

These chores call for different Claude Code features. The Monday prompt suits a routine, which is a prompt scheduled to run on Anthropic infrastructure, so he no longer types it by hand. The release notes suit headless mode, the option to drop to when a job needs your own pipeline. The deciding question is where the job must run: a routine for scheduled work on Anthropic infrastructure, headless mode for work in his pipeline. Both are taught under automating repeat work in the Claude Academy course Claude Code in Action.